**Q: I don't want every new hire from our identity provider defaulting to the coding seat. Can Claude Enterprise provisioning put people straight on the right seat? We have Chat and Chat + Claude Code seats.**

Yes. Use Advanced Group Mappings together with JIT or SCIM provisioning, which lets you provision users directly to a specific seat type. Without that, a legacy Claude Enterprise plan with Chat and Chat + Claude Code seats gives each newly provisioned user the highest seat type available, meaning Chat + Claude Code whenever one is available.

These two seat types are legacy and are not offered on new Enterprise contracts, which use a single Enterprise seat. HIPAA-ready Enterprise organizations are the exception, since they are provisioned with the separate types.